A market-research tool on Claude Managed Agents splits each report among several helper agents, and all of them query slow data vendors. The developer asks whether every helper needs its own configuration to keep working while those queries are pending.

One setting on the session handles it. Async tools let an agent continue while its tool calls run, and a session's `async_tools` setting covers the primary thread, subagents and the threads of workflow runs. Calls from any of these that wait on the client reach the session stream as they come, so the client can pick them up there.

Two kinds of thread fall outside the setting: an advisor's thread and an outcome evaluation's thread. Creating the session with `async_tools={"type": "enabled"}` therefore reaches the research helpers running as subagents, but not an advisor or an outcome evaluation in that same session.